# Timing plan: what happens when in a move to self-hosted Claude Managed Agents 0.20.0

Several tasks in the upgrade from 0.18.0 or earlier depend on order. This plan groups six of them by moment.

**Ahead of the maintenance window**

- With PgBouncer in transaction mode (Azure's built-in PgBouncer counts), change how the servers connect. Sessions can otherwise end permanently. Also inspect connection strings you wrote for forms that stop the server from starting.
- Give every connection string that uses a password either `sslmode=verify-full` or `require_auth=scram-sha-256`, so an impostor host can't collect the password. The second option depends on SCRAM support in the database and in any pooler. The Docker Compose stack's own string is exempt.
- On Google Kubernetes Engine, hold cluster upgrades while the cluster or sandbox chart uses `v1alpha1`, because they can break sandboxes. From version 1.36.3-gke.1767000 onward, avoid Helm 4.0.0 through 4.1.0, which the sandbox chart can refuse. Helm 3 and Helm 4.1.1 or later are fine.
- Set `workflows.enabled` to `false` in the new release's files.

**Either side of the upgrade**

- Delete vaults and credentials that were archived before 0.20.0. Their secrets can linger in your database or secret manager.

**Depends on your release**

- Requests to `sessions/{id}/sandbox`, `sessions/{id}/egress`, `environments/{id}/sandbox_options`, and `admin/model_requests/{message_id}` under `/cma-server/` need `self-hosted-2026-12-01` in `anthropic-beta`, set per request and never as a client default. Lacking it, they return `400`. On 0.17.0 or earlier, add it only after upgrading.

**Once you're committed to 0.20.0**

- Dynamic workflows can be turned on. Following the first run, rollback requires a backup restore that discards later writes.